**Questions and answers on tailoring the litigation-legal profile**

These answers describe what the `/litigation-legal:customize` skill, in the litigation-legal plugin of Anthropic's claude-for-legal repository, instructs Claude to do.

*Where do document formats live?* House style holds them: brief style, declaration format, the demand letter template, deposition outline structure and the legal hold template. Wording for severity is kept apart in the severity vocabulary map, which translates labels across client, internal and court-facing outputs.

*Can the protections on drafts be removed?* The skill says not to remove the FRE 408 / privilege gate on `/demand-draft`, which it calls load-bearing. The same applies to the privilege header on matter outputs, source attribution tags and the `[verify]` tags attached to cited authorities. The `[review]` flag and the "do not file without attorney review" framing count as load-bearing too, and Claude is to flag any degradation of guardrails.

*What happens when a new firm is added?* Standing outside counsel (OC) relationships sit in landscape, beside regular adversaries, friendly and unfriendly venues, and judges to know. With a new standing firm for IP matters, `/oc-status` picks it up in weekly sweeps for IP-tagged matters.

*What does a tighter high-risk threshold do?* It sends more inbound demands and subpoenas through `/matter-briefing` and `/oc-status`.

*Does going defense-only disable demand letters?* It does not. After a switch from mixed to defense-only, `/demand-draft` keeps working for defense-side pre-suit demands from a different starting frame, while `/matter-intake` drops its plaintiff-side questions.

*How is a matter type dropped?* Sections are never deleted. Claude offers to label the matter type `[Not currently handled]` and explains the resulting change to intake routing.